**AI-generated images: a Claude vision limitation**

The AI-generated images limitation of Claude vision means that Claude cannot determine whether a picture was produced by AI. It holds for vision on every Claude model, including Claude Opus 5.6. If a prompt asks the question anyway, the reply might be incorrect. For that reason, an application on the Claude API should not rely on Claude to detect fake or synthetic images.